A Bundle in the Claude API beta holds credentials, and there is a cap on how many it can hold. Once a Bundle is full, a create request fails with status 400; no other kind of request produces this error. The code for that situation is `credential_limit_exceeded`, and its details object is named `BetaCredentialLimitExceededErrorDetails`.